A launch is planned for next month, and a product manager at a fitness app company asks her lawyer whether the new AI coaching feature must wait for a policy rewrite.

The Timing section of the policy-monitor skill's direct query output addresses this. The skill belongs to the `ai-governance-legal` plugin in the anthropics/claude-for-legal repository, and direct query mode checks a described practice against the AI policy. Timing depends on severity. A REQUIRED gap means the policy makes a commitment the practice contradicts, or an approved use case lacks coverage and affects external parties. An ADVISABLE gap means the policy is silent but not in conflict.

For REQUIRED, the recommendation reads: "Policy update should happen before this practice goes live — or immediately if it's already running." For ADVISABLE, it reads: "Can proceed; update at next policy refresh."